`content_block_delta` is the repeating event in the life of a content block, which is one piece of a Claude API message such as text or a `tool_use` call. It fires for each token or chunk and carries an incremental content update. Two other events surround it. `content_block_start` comes before the deltas and announces that a new text or `tool_use` block is beginning. `content_block_stop` comes after them, when the block finishes, and marks that block as complete.